A weather-data startup wants a small Python program on its host that waits for new agent sessions and starts a detached container for each forecast-plotting job. The open questions are which credential the host uses and who marks the work as stopped.

With Claude Managed Agents self-hosted sandboxes (beta, header `managed-agents-2026-04-01`), the Python SDK poller runs on the host with the environment key:

```python
async def main() -> None:
    environment_key = os.environ["ANTHROPIC_ENVIRONMENT_KEY"]
    environment_id = os.environ["ANTHROPIC_ENVIRONMENT_ID"]
    async with AsyncAnthropic(auth_token=environment_key) as client:
        async for work in client.beta.environments.work.poller(
            environment_id=environment_id,
            environment_key=environment_key,
            auto_stop=False,
        ):
            await launch_container(work)
```

The key appears twice, as the client's `auth_token` and as a poller argument. Each loop iteration yields one claimed work item, and `launch_container`, a function that the startup writes, starts one sandbox for it. `auto_stop=False` is there because the launched sandbox owns the stop call. The environment key itself never enters a sandbox.